**File store types and `backend` values**

A file store is what switches on the Files API for a self-hosted Claude Managed Agents server. The feature is in preview there and stays off until the operator provides one. The `backend` setting identifies the kind of store:

| Store | `backend` |
|---|---|
| Amazon S3 bucket | `s3` |
| Google Cloud Storage bucket | `gcs` |
| Azure Blob Storage bucket | `azure` |
| Directory | `directory` |

A directory is an option only for servers that run on one host.